A pub-quiz generator assembles packs of fifty questions, and a helper agent researches each topic. Its replies drift into neighboring subjects and give no hint of where a date or name was found, so the main agent has nothing to check.

In a Claude Managed Agents (beta) multiagent session, the worker runs on its own `system` prompt, and only its report returns to the coordinating agent. A narrow prompt shapes that report. This one, for a researcher on `claude-haiku-5-5`, is passed to `client.beta.agents.create(...)` in the Python SDK:

```python
system="Answer exactly the question you are given. Search and read as much as you need, then report concise findings with a source URL or file path for every claim."
```

The first sentence fixes the scope. The second allows extensive reading inside the worker's own context, asks for a concise result and attaches a URL or file path to each claim, which the lead can use for verification.